**I've wired up `PATCH` for editing the text of a memory in Claude Managed Agents, since it's a partial change. Correct?**

Switch it to `POST`. UpdateMemory, the operation that modifies a text document in a Claude Managed Agents memory store, uses `POST` on the memory's own URL, not `PATCH` or `PUT`. The memory is selected by its `mem_...` ID.

What you send decides what changes: new `content` edits the text, a new `path` renames the memory, and both together do the two things in one call.

```http
POST /v1/memory_stores/{memory_store_id}/memories/{memory_id}
anthropic-beta: agent-memory-2026-07-22

{"path": "<new path>", "content": "<new text>"}
```

For your text-only edit, send `content` alone. The endpoint is in beta, and adding `managed-agents-2026-04-01` beside the header shown returns a 400.